**Q: Our team never set up its own review framework. Does the product-legal launch review still look at advertising claims and AI?**

It does, through the default 8-category framework that the launch-review skill in Anthropic's claude-for-legal repository uses when a team has none. Category 7, Marketing claims, asks whether any claims need substantiation and is auto-skipped if the launch has no marketing component. Category 8, AI governance, asks whether the launch uses AI in any form, whether the use case is in the registry, whether an AIA is done and whether vendor AI terms were reviewed. It is auto-skipped if Step 2 of the skill's workflow, which checks for AI before the framework walk, detected no AI component.